**Update Bundle Credential (Claude Tag, beta Organization API)**

Update Bundle Credential changes one credential of a Claude Tag Bundle, and the credential keeps its identifier.

```
POST /v1/organizations/claude_tag/bundles/{bundle_id}/credentials/{credential_id}
```

In this endpoint of Anthropic's beta Organization API, a field left out is unchanged, and if any field is refused, no field is stored. The request must include the secret when the update lets the credential match requests it did not match before, or when it changes a setting in `auth`. A credential whose `read_only` is true is changed in claude.ai.